A manufacturer's parts-catalog agent names a Claude model by its model ID, but the company's Foundry resource has that model under a deployment name that the cloud team picked. A developer has written a small proxy just to swap one name for the other.

A self-hosted Claude Managed Agents server does this translation itself. `inference.model_id_overrides` is a map from a model ID to the exact ID that the provider expects. With the `foundry` provider, that ID is a deployment name. She replaces the placeholder key with the ID her agent uses:

```yaml
inference:
  provider: foundry
  model_id_overrides:
    "<model-id>": "catalog-deployment"
```

The setting works with `bedrock`, `vertex`, and `foundry` only. It has no default and no environment variable, so it goes in the YAML settings file: `compose.config.yaml` on Docker Compose, or the Helm chart's `server.config` value on Kubernetes.